For zero data retention (ZDR), Claude's text editor tool is marked eligible. The tool, which lets Claude view, create and edit text files, is client-side: it is run in the developer's environment, where the application performs the file operations that Claude requests. The eligibility comes with an exception to keep in mind, which is that restrictions apply to Covered Models.